**Q: Is there an Anthropic write-up about which companies tried Claude Opus 4.6 before it launched?**

Yes. Anthropic published an article titled "Behind the model launch: What customers discovered testing Claude Opus 4.6 early" on February 9, 2026. It follows four customers through their early access period, the short window in which selected companies work with a model before its public launch. The four are Harvey, bolt.new, Shopify and Lovable. The article describes the approaches each team took, the breakthroughs they found, and what they learned about Claude Opus 4.6 before anyone else, with comments from staff at the companies.